**The method surface of the Zoom Meeting SDK React Native wrapper**

Anthropic's knowledge-work-plugins repository on GitHub contains a partner-built Zoom plugin, a Claude plugin for planning, building and debugging Zoom integrations. Among its skill references is a Wrapper API Reference for the Zoom Meeting SDK React Native package. That document has four parts: the init config, the methods, highlights of the join config and highlights of the start config.

The methods part lists six signatures:

```ts
initSDK(config): Promise<boolean>
isInitialized(): Promise<boolean>
joinMeeting(config): Promise<number>
startMeeting(config): Promise<number>
updateMeetingSetting(config): void
cleanup(): void
```

Sorted by return type, the six fall into three pairs. The first pair concerns initialization: both `initSDK(config)` and `isInitialized()` hand back a `Promise<boolean>`, a promise that resolves to true or false. The second pair gets a user into a meeting: `joinMeeting(config)` and `startMeeting(config)` each produce a `Promise<number>`, so the awaited value is numeric and not boolean. The third pair, `updateMeetingSetting(config)` and `cleanup()`, is declared `void` and gives the caller no promise and no value.

A second way to sort them is by argument. Four methods accept a `config` object: `initSDK`, `joinMeeting`, `startMeeting` and `updateMeetingSetting`. The remaining two, `isInitialized` and `cleanup`, are called with empty parentheses. The reference describes config fields for three of the four config-taking methods, in its init, join and start parts.